**Can an IP address alone tie a Claude Compliance API activity to entries in our SIEM, or are there better fields?**

IP address is one of five join keys. A SIEM (security information and event management system) can be matched against the Compliance API's `Activity` records, the entries in its Activity Feed, on these fields:

- `actor.user_id`
- `actor.email_address`
- `actor.ip_address`
- `actor.user_agent`
- `created_at`

The first four belong to the `actor` object and describe who acted and from where: the user ID, email address, IP address, and user agent. The fifth, `created_at`, is the activity's timestamp and lets you line records up in time.